Over a weekend, a product manager named Daniel put together a good-looking app that worked on the first demo. On Monday he proposed that his company offer a service letting non-programmers ship real software the same way, and his lead engineer said the two jobs were not alike. Daniel wants to know whether anyone operating such a service agrees.

The description of Lovable's Code with Claude session, "How Lovable vibecodes production software at scale", takes the engineer's side. It grants that "Vibecoding a beautiful, working prototype is easier than ever." It then argues that "Running a platform that non-developers use to ship production software is a different engineering problem."

In the session, Fabian Hedin, Cofounder and CTO of Lovable, walked through the systems built to run Claude reliably at consumer scale, including a fleet-learning layer that catches coding mistakes and an eval loop that gates every model release.